**My Claude API agent feels chatty. It makes lots of small tool calls, introduces each one, and then writes a long confirmation. Is rewriting my prompts the only way to trim that?**

A request parameter addresses all three complaints. The Claude API's effort setting, placed in `output_config`, adjusts the tradeoff between thoroughness and token efficiency. Lowering it has three expected effects in an agent:

- Tool calls become fewer and more consolidated.
- Preamble, the text written before getting to the action, shrinks.
- Confirmations become terser.

If you currently run at `max`, for example, you could step down to `medium`, which is often a favorable balance:

```json
{
  "output_config": {"effort": "medium"}
}
```

Since effort is a tradeoff, the token efficiency comes at the expense of some thoroughness. The setting applies on models that support the effort parameter.